**When the agent list could only be read after the restore**

An agent list read after a self-hosted Claude Managed Agents database restore is incomplete, because pauses newer than the backup are missing from it. An administrator in this position records the agents shown as `pausing` or `paused` and then pauses all agents, including the archived. Any agent outside that record stays paused unless it certainly wasn't paused before the restore. With a list taken beforehand, the job is smaller: re-pause the agents noted then. Either way, workers and applications stay stopped during this re-pausing step.